# Worked example: a Python guard for thinking budgets on AWS

An application can reach Claude on AWS through three offerings, and it should attach a thinking budget only where one is supported. The budget belongs to extended thinking, a deprecated Messages API setting written as `{"type": "enabled", "budget_tokens": N}`. The table below is the application's own data. Its keys are display names chosen for readability and are not API identifiers.

```python
FOUR_MODELS = {
    "Claude Opus 4.5": "available",
    "Claude Haiku 4.5": "available",
    "Claude Opus 4.6": "deprecated",
    "Claude Sonnet 4.6": "deprecated",
}

SUPPORT = {
    "Amazon Bedrock": {"Claude Haiku 4.5": "available"},
    "Amazon Bedrock (bedrock-runtime)": FOUR_MODELS,
    "Claude Platform on AWS": FOUR_MODELS,
}

def thinking_budget(platform, model, budget):
    status = SUPPORT[platform].get(model)
    if status is None:
        raise ValueError(f"{model} is not listed for extended thinking on {platform}")
    if status == "deprecated":
        print(f"Warning: extended thinking is deprecated for {model}")
    return {"type": "enabled", "budget_tokens": budget}
```

Claude Platform on AWS and Amazon Bedrock (bedrock-runtime) share one dictionary because their support matches: two 4.5 models available and two 4.6 models deprecated. The other Amazon Bedrock offering has a single entry.

Tracing a few calls shows the differences:

- Claude Opus 4.5 on Amazon Bedrock raises the error, while the same model on bedrock-runtime returns a budget.
- Claude Sonnet 4.6 on Claude Platform on AWS prints the warning and returns a budget.
- Claude Haiku 4.5 passes silently on all three. It would pass on any platform added to the table, including Microsoft Foundry hosted on Azure, where it is again the sole model, because its status is available everywhere the feature is listed.

The guard does not validate the number. A budget must be at least 1,024 tokens and less than the request's `max_tokens`.